**Q: Can IT keep Claude for Outlook from deleting mail, even if a user clicks approve?**

Yes. Deleting is enabled by default, and an administrator can turn it off. The add-in then refuses these actions in every permission mode, and users cannot approve them:

* Moving an email, draft, or folder to Deleted Items or Junk Email, or into a folder inside either.
* Deleting emails or drafts through the Microsoft 365 connector from within the add-in.

Three things fall outside the setting: the Microsoft 365 connector used elsewhere (Claude on the web, Claude Desktop, or a Claude for M365 add-in deployed without the setting), the delete tools of other connectors, and retention policies that empty a folder Claude filed mail into.